**Q: My manager wants a short list. What does adopting MCP let an application do?**

Three things, each in a standardized way. With the Model Context Protocol (MCP), an open protocol that links LLM applications to external data sources and tools, an application can:

1. Share contextual information with language models.
2. Expose tools and capabilities to AI systems.
3. Build composable integrations and workflows.

If your manager wants it in one sentence: MCP standardizes how an application gives a model context, how it makes tools and capabilities available to an AI system, and how it builds integrations and workflows that can be composed.